**Making a gateway-specific model selectable in Claude Code**

A model with a non-standard or gateway-specific ID can be offered in the Claude Code `/model` picker while the built-in aliases stay as they are. To get that extra entry, put the model ID in the environment variable `ANTHROPIC_CUSTOM_MODEL_OPTION`. To declare what the added model supports, write a comma-separated capability list such as `effort,thinking` and assign it to `ANTHROPIC_CUSTOM_MODEL_OPTION_SUPPORTED_CAPABILITIES`.